Halfway through a batch of browser actions from Claude, say a `type` call, something breaks. The right response is to stop rather than continue with the remaining actions. Describe the problem in the result for the broken call and flag it as an error. The calls after it in that turn are not run, yet each needs an error result too. For manual handling of `browser_toolset_20260801` on the Claude API, the flag is `is_error: true`, and the skipped calls get this wording, unchanged:

```
Not executed: an earlier action in this turn failed.
```